A parish administrator has only one copy of a building-use agreement and worries about ruining it while she edits and rearranges pages with Claude's help.

PDF Tools, a Claude marketplace plugin for Claude Desktop and other local MCP hosts, addresses the worry in two ways, according to its listing. First, edits are kept local, with active-document tracking and automatic backup behavior for same-file mutations. A same-file mutation is a change written to the file that is already being worked on, and those are the changes the backup behavior applies to. Second, the page organization tools, which merge, split, rotate and reorder pages, keep the original intact by saving organized output as a new file. If she reorders the agreement's pages, the result is a separate file and her starting document stays as it was.